Dictation in Claude is a way of typing with your voice. You speak, your words appear as text in the message box, and Claude answers in text just as it would to a typed message. The feature replaces the keyboard and changes nothing else about the conversation. Dictation is available in Claude on the web, on mobile and in the desktop app, and it understands many languages.